Museum curators using a collections tool choose which details they record for each exhibit: one wants artist and medium, another wants species and habitat. The program assembles the record layout from those choices while it runs, so no fixed class exists for the developer to hand to Claude.

Claude's structured outputs, which make a response follow a JSON schema sent with the request, accept that schema as plain JSON. This raw form is the fit whenever the schema doesn't come from a type in your programming language: it lives in a file, sits in an OpenAPI spec, or is built by code at runtime. In Python, the developer builds a dictionary and passes it as `output_config` to `client.messages.create()` with a supported model such as `claude-opus-5-6`:

```python
fields = ["artist", "medium"]
output_config = {
    "format": {
        "type": "json_schema",
        "schema": {
            "type": "object",
            "properties": {f: {"type": "string"} for f in fields},
            "required": fields,
            "additionalProperties": False,
        },
    }
}
```